**Retrying a refused thread turn, and what may differ in the request**

When a refused turn belongs to a message thread, moving it to another model requires the whole conversation. Send it in a new create request, or send it with `thread` left out. As for editing the request, the permitted changes are `resumption` itself plus whatever a fallback credit retry may alter, namely its "Can change" and "Can be removed, not added" fields. Both rules govern the retry on another model in Resumable Messages, a Claude API beta (`resumption-2026-10-08`), whether that model takes over or starts again.